**Q: Which fields can I count on for every collaborator row from the Claude Compliance API, whatever kind of grant it is?**

Three fields appear on every entry returned by List project collaborators (`GET /v1/compliance/apps/projects/{project_id}/collaborators`). The `type` field says what kind of principal holds the grant: `"user"`, `"group"`, `"organization"` or `"organization_role"`. The `granted_at` field is a timestamp in RFC 3339 format recording when access was granted, such as `"2019-12-27T18:11:19.117Z"`. The `role` field is the role granted on the project, and it is one of `"admin"`, `"editor"`, `"owner"` or `"viewer"`. A table with columns for these three fields works for all rows, while the field that identifies the principal differs from one `type` to another.